**Will warnings in a Server Card check break my build?**

*I want `server-card/check` in CI, but my test card is served over plain HTTP and gets a warning. Does that count as a failure?*

Warnings don't fail the run. The MCP Inspector CLI's `server-card/check` method tests how a Server Card, the JSON document describing a remote MCP server, is hosted:

```bash
mcp-inspector --cli --method server-card/check https://example.com/mcp/server-card
```

It exits `15` with code `server_card_check_failed` only when a check fails, such as an unreachable card, a schema error or missing CORS headers. The report is printed first, so you can see which check failed.

Watch for one gap. A `400`, `404`, `405`, `406` or `410` means no card is offered, so the remaining checks are skipped and the run exits `0`. A mistyped URL passes unless you also check the report.